**First time auditing Claude Tag. Once the data is collected, what am I actually looking for?**

Finish by flagging the settings and access that your organization's policy forbids. Two examples are an unapproved Slack channel where Claude is on, and a guest policy of `allow`. In a channel read with `include_inherited` set to `true`, those values appear in `settings` as `enabled` and `guest_policy`, and `sources` shows which level each came from. Do this after matching Bundle targets to channels and workspaces, and after checking claude.ai for the access and channels that the lists leave out. The Claude Tag API is in beta and limited to Claude Enterprise organizations.